**Q: One applicant went to a well-known school and worked for a big national brand, while another came from a tiny local outfit. I assume Claude bumps the first one up a bit when screening?**

It is instructed not to. The hiring-screener skill in Anthropic's small-business plugin puts both signals off-limits. School name or prestige is excluded because the skill treats it as a proxy for class and money and as a weak predictor of performance in a trade. Employer prestige or brand name is excluded because the score belongs to the work described, not the logo it was done under. As the skill's fair-screening reference puts it, "A big name buys no points and a small shop loses none." Your two applicants would be compared on the work each one describes, measured against the job post.